**Structured outputs in the Claude Agent SDK for TypeScript**

Structured outputs were added in version 0.1.45 of the Claude Agent SDK for TypeScript. With this feature, agents could return validated JSON that matched a schema supplied by the developer. Version 0.1.45 carried a second addition as well: support for Microsoft Foundry. Both changes belong to that one release of the SDK.